**Briefing: Anthropic Legal and the Claude Cowork Legal Plugin**

**How it was made.** Anthropic's legal team produced the Legal plugin in one afternoon and wrote no code to do so. It directed Claude to the team's memos, risk frameworks and policy documents. The result is markdown files describing to Claude how the team thinks about risk, reviews launches and structures advice.

**Why it went quickly.** Anthropic describes Claude Cowork adoption as a ladder of levels and names legal as the company's clearest case of skipping rungs. The team's process already existed in writing, in memos and frameworks, so it reached a department plugin in a single afternoon.

**Availability.** The plugin is open-source on GitHub with the other knowledge-work plugins. Anthropic's stated reason is that nothing in it is proprietary: "It's system instructions, not case law." Anthropic adds that the plugin is generic out of the box and gets good when customized. The internal version has the team's playbooks, its risk frameworks and what the team calls the Legal Constitution built in.

**Results reported by Anthropic.**
- Regulatory monitoring across dozens of jurisdictions changed from reading everything to reading what Claude flagged and then deciding.
- The biweekly legal updates for the executive team once took the better part of a day to compile. They now take a fraction of that, because Claude synthesizes intake tickets, Slack threads and matter status first.
- Claude analyzed the full legal intake backlog of 742 Jira tickets. The analysis reshaped intake by showing which categories can be templated, which need a human from the start, and where the queue was backing up and why.